**No SDK in the request path: can Claude API spans still join my Ruby trace?**

Yes. An application that builds its own HTTP requests to the Claude API, or uses some client other than the Anthropic Ruby SDK, passes the link along in the request headers. While the application's OpenTelemetry span is active, it copies that span's trace context into the headers it is about to send.

```ruby
tracer.in_span("summarize_issues") do
  OpenTelemetry::Trace::Propagation::TraceContext.text_map_propagator.inject(headers)
  # ... send the HTTP request with these headers ...
end
```

Here `tracer` is the application's tracer and `headers` holds the outgoing request headers. The method doing the copying is `text_map_propagator.inject`.